**`CLAUDE_CODE_PROVIDER_MANAGED_BY_HOST`**

`CLAUDE_CODE_PROVIDER_MANAGED_BY_HOST` is set by an app that runs Claude Code inside itself, and it creates an exception to managed settings precedence. Claude Code then prefers that app's model configuration to the `model`, `fallbackModel`, `modelPicker` and `modelOverrides` keys from every managed source. The app's configuration also wins over model-selection variables in a managed `env` block, such as `ANTHROPIC_MODEL` and the `ANTHROPIC_DEFAULT_*_MODEL` family. A managed `availableModels` allowlist remains enforced unless the app supplies its own.